Checking a session's status on a self-hosted Claude Managed Agents server can be done in a browser or in a terminal. In the browser, open the console on your server, select **Sessions**, and pick the session, bearing in mind that sessions started with the server API key show up for administrators only. To follow along from a shell, give the session's ID, which starts with `sesn_`, to `ant beta:sessions connect <session_id>`.